**The 7-day and 10-day response times in MCP**

Ten business days is the response time for the one Model Context Protocol (MCP) escalation that has a single step, to a Lead Maintainer, with nothing after it: a disagreement among Core Maintainers. Seven business days applies when the path runs from a Core Maintainer to a Lead Maintainer over a role-holder's call. That covers a contributor who disputes a Maintainer's decision or who disagrees with the leader of a working group (WG Lead) or interest group (IG Facilitator).